Zero data retention eligibility with restrictions for Covered Models, plus HIPAA readiness eligibility, is the data handling profile of the call that sizes a prompt before Claude receives it. A developer who makes that call gets back an `input_tokens` estimate for the message. The feature is token counting on Claude Platform, and both statuses apply to the endpoint `/v1/messages/count_tokens`. Anyone reading the zero data retention status should keep the Covered Models exception in view, since the eligibility is not unconditional.